`always_ask` and `auto` come with a prerequisite when they are applied to a custom tool in Claude Managed Agents: the SDK that serves the custom tool must be upgraded first. In a self-hosted sandbox, where tools run on your own infrastructure, custom tools are served by the SDK worker, since the `ant` CLI worker has a fixed toolset. That worker's SDK is therefore the one to bring up to date before setting either value.